Agentic Mode, the 1Password browser extension feature that guards the vault while an AI agent controls the browser, is on by default at the extension level. It functions even for someone who has not set up 1Password for Claude, the beta integration for signing in with stored logins. Opening the 1Password extension at any time lets the user confirm that Agentic Mode is active or cancel the current task.